The head of internal tools at an architecture practice has lost track of the add-ons that staff use with Claude. Some were published by her team and others were built by individual architects for themselves, and she wants one inventory of both.

List Plugins, in the Claude API's beta Organization endpoints, returns the Plugins created under the organization:

```
GET /v1/organizations/plugins
```

Plugins live in plugin marketplaces, and this call reaches two kinds: the organization's own marketplaces and members' personal ones. The official add-ons and the architects' own work therefore appear in the same listing. Results are ordered newest first, which puts the most recently created Plugins at the top of her inventory.